**Q: Someone mentioned that Claude got a way to hide your money figures when you're out in public. When did that arrive, and what is it called?**

It's called privacy mode, and it belongs to Personal Finance, a beta feature in Claude for individual accounts. The Claude changelog announced it as available on December 18, 2026, under the title "Privacy mode for Personal Finance is now available." The stated purpose is that you can open Personal Finance without showing your balances to everyone nearby. The changelog entry carries a beta label and lists Individual as the account type.